**Can the C# Bedrock client count tokens?**

Yes, provided you are on a recent enough release. The Anthropic.Bedrock package, the part of the Anthropic C# SDK that works with Amazon Bedrock, added support for token counting on the Bedrock client in version 1.2.0, released on 2026-12-16. Token counting means finding out how many tokens a given input amounts to. If your project references an older release, such as 1.1.2 from 2026-12-09 or 1.1.0 from 2026-12-01, that release predates the feature. Check which version of Anthropic.Bedrock your project uses and move to 1.2.0 or later to count tokens through the Bedrock client.